One design might aim for the smallest change with maximum reuse, another for maintainability and elegant abstractions, and a third for a balance of speed and quality. Producing such alternatives is the job of 2-3 agents that Claude is instructed to run in parallel, focused on minimal changes, clean architecture or pragmatic balance. They are the code-architect agents of Phase 4 (Architecture Design) in `/feature-dev`, the command of the Feature Development Plugin in the GitHub repository anthropics/claude-plugins-official.